A house painter who has always worked alone is thinking about going into business with his cousin, and he wants to know whether sharing ownership changes how his income reaches his tax return.

The table of business types in the tax-season-organizer skill, part of Anthropic's Small Business plugin, covers both arrangements. A sole proprietor or single-member LLC reports income on Schedule C, which feeds the owner's personal 1040, and owes self-employment (SE) tax, the Social Security and Medicare charge on business profit. A partnership or multi-member LLC reports through Schedule K-1, which also feeds the personal 1040, and SE tax applies on earned income. For the painter, the income ends up on his personal 1040 either way; the form that carries it there changes from Schedule C to Schedule K-1. The plugin does not give tax advice, and its outputs should be reviewed by a qualified professional where appropriate.